**How many messages does `summarize-channel` read?**

The default limit is 100 messages. In the partner-built Slack plugin in Anthropic's anthropics/knowledge-work-plugins repository, the `summarize-channel` command has Claude find the channel's ID first and then fetch its content. That second step reads: "Use the `slack_read_channel` tool to read recent messages from the channel (default limit of 100 messages)." The scope is therefore recent messages, and the limit is expressed as a count of messages. The instruction names no number of days or date range. Thread replies are handled separately, in a later step that uses `slack_read_thread`.